Both artifact endpoints of the Claude Compliance API share one 404 message, with type `not_found_error`:

```text
Artifact version not found: 'claude_artifact_version_01KmNpQrSt3UvWxYz5AbCdEfG'
```

It means that the ID in the path matches no artifact version readable through the API. Deletion of the parent chat is one explanation: artifacts are usually deleted along with the chat they were created in, and that includes a user deleting the chat in claude.ai. The rule has exceptions, so some content can remain after a chat delete.